The usage example in Anthropic's May 13, 2026 article "Best practices for computer and browser use with Claude" calls `client.beta.messages.create` with `model="claude-sonnet-4-6"` and `betas=["computer-use-2025-11-24"]`. It declares a tool of type `computer_20251124` named `computer`, whose `display_width_px` and `display_height_px` are the resized screenshot's dimensions (`display_w`, `display_h`). The text instruction comes before the image, and `b64` holds the base64 PNG.

```python
response = client.beta.messages.create(
    model="claude-sonnet-4-6",
    max_tokens=4096,
    betas=["computer-use-2025-11-24"],
    messages=[{
        "role": "user",
        "content": [
            {"type": "text", "text": "Click on the Submit button"},
            {"type": "image", "source": {"type": "base64", "media_type": "image/png", "data": b64}},
        ]
    }],
    tools=[{
        "type": "computer_20251124",
        "name": "computer",
        "display_width_px": display_w,
        "display_height_px": display_h,
    }],
)
```